**Q: "We couldn't verify your browser" when logging in from the Claude add-in in Excel. Wrong account?**

The account isn't what this message is about. During sign-in to Claude for Microsoft 365, the add-in opens a browser page, and this message means the browser check on claude.ai couldn't finish. The fix is on the network, so it's one for your admin. When sign-in is managed from the Enterprise Admin Console, the network needs to allow these two entries:

```text
hcaptcha.com
*.hcaptcha.com
```

Once both are allowed, sign in again from the add-in.